**Why bother doing the task myself before asking Claude for a skill? Couldn't I just describe what I want?**

Describing it upfront is a valid way to make a skill, which is a set of written instructions that Claude opens when a job matches it. Starting from finished work has a specific benefit, though: your own work shows Claude things you would not have thought to write down. When you rewrite a paragraph well, for instance, you follow implicit rules, and Claude can extrapolate them from the original and your version. So when you have done a piece of work well, ask Claude to work out the rules you followed and save them as a skill.